To join VoIP audio and then mute itself, a Zoom Windows Meeting SDK app makes two calls on the audio controller once the meeting status is `MEETING_STATUS_INMEETING`:

```cpp
audioCtrl->JoinVoip();
audioCtrl->MuteAudio(0, true);
```

Here `audioCtrl` is an `IMeetingAudioController*` returned by `g_meetingService->GetMeetingAudioController()`, and both calls sit behind a null check on that pointer. The Zoom plugin in Anthropic's `anthropics/knowledge-work-plugins` repository shows this audio setup at the start of its `SetupControllers()` example.